**Beginner here. My Foundry hostname is `acme-agents.services.ai.azure.com`. What goes in the self-hosted Claude Managed Agents settings file?**

Take the first part of that hostname, `acme-agents`. Microsoft Foundry hostnames have the form `<resource>.services.ai.azure.com`, and the leading piece is the name of your Foundry resource. Put it in `inference.foundry.resource`, and set `inference.provider` to `foundry`:

```yaml
inference:
  provider: foundry
  foundry:
    resource: acme-agents
```

With these lines, a self-hosted Claude Managed Agents server sends its model calls to Microsoft Foundry. The sample has no credential in it because the server takes the credential from its environment, where it is either a Foundry API key or a Microsoft Entra ID identity.